The Data retention page in the Claude Console (https://platform.claude.com/data-controls/retention) shows whether Legacy zero data retention (Legacy ZDR) is on for an internal organization, the staff-use organization set up for the Enterprise Frontier Safeguards beta. Switch to that organization and reload the page. Under **Policy for new workspaces**, **Legacy ZDR** takes the place of **Anthropic managed** once it's on. Ask the Anthropic account team if it doesn't turn on.